**Shortest way to dump batch IDs to the console while debugging?** *Just experimenting with Claude's Message Batches API in Java. I've submitted a few test batches and would like to see what's there.*

One chained statement in the Claude Java SDK covers it:

```java
client.messages().batches().list().autoPager().forEach(b -> System.out.println(b.id()));
```

Reading from left to right, `list()` requests the Message Batches, `autoPager()` iterates across the pages of that listing, and `forEach` runs the lambda for each batch, which here prints `b.id()`. Those IDs are the values that other batch calls accept. You can pass one to `client.messages().batches().retrieve(...)` to check a batch's processing status, or to `client.messages().batches().cancel(...)` to stop a test batch that you no longer want.